Shadow mode suits the tuning phase of an Inference hooks policy in a Claude Enterprise organization. The AI security server receives live traffic and answers with verdicts just as it would when enforcing, yet requests continue to the model after a deny or when the server can't be reached. With **Validate tool calls** on, tool call frames are delivered and no tool call is blocked. One exception applies when **Check files** (beta) is on: a few files are still refused, for example if Anthropic can't read the organization's settings.